Rows from `/v1/organizations/analytics/projects`, the Claude Enterprise Analytics API endpoint for the new projects experience, differ from classic project usage rows in several fields. `project_id` begins with `chan_` where classic IDs begin with `claude_proj_`. `distinct_session_count` takes the place of `distinct_conversation_count`. An added field, `project_status`, is `active` or `archived`, and it is `null` for a deleted project. `project_name` is `null` for a project that is private, deleted, or unnamed.